Putting a URL, an image or a video into a Zoom Rooms Digital Signage library takes one write scope, and so do updating an image or video file, editing a content item's attributes and deleting an item. According to the granular OAuth scopes reference in the Zoom plugin from anthropics/knowledge-work-plugins, all of these calls use `zoom_rooms:write:digital_signage_library_contents:admin` or `zoom_rooms:write:digital_signage_library_contents:master`.